Claude Platform on AWS and Claude Models on Google Cloud (Anthropic managed) both offer Claude Managed Agents cloud sandboxes, in addition to the Claude API itself. A cloud sandbox is the isolated Linux container given to each session that references a `type: cloud` environment. Availability through these two platforms is in beta, which matches the feature's status on the Claude API.